The `results` method under `client.messages.batches` in the Anthropic Python SDK takes the ID of a Claude Message Batch (Messages API requests run asynchronously) that has ended, and it can be looped over entry by entry. Refused requests are the entries that meet two conditions together: the result type is `succeeded` and the stop reason is `refusal`.

```python
client = anthropic.Anthropic()
batch_id = os.environ["MESSAGE_BATCH_ID"]

for entry in client.messages.batches.results(batch_id):
    if entry.result.type == "succeeded" and entry.result.message.stop_reason == "refusal":
        print(entry.custom_id)
```